Three company-provided MCP servers were supposed to appear in Claude Code after a policy update, and a data analyst sees only two. She assumes her installation is broken and considers reinstalling.

A quicker step is to run `/status`. Her administrator provides these servers through `managedMcpServers`, a managed setting available from Claude Code v2.1.259, and Claude Code validates each entry separately. An entry loads only if it passes every check. One that fails is dropped, a notice is recorded for `/status`, and the remaining entries load normally, which matches what she sees.

The checks require `type` to be `http` or `sse` and `url` to be `https://`. They forbid `command`, `args`, `env`, `headersHelper` and `${VAR}` references, and they restrict the characters in names, keys and values. She forwards the notice so the administrator can repair the entry. A Claude apps gateway runs the same checks when it boots.